Security trainers use Ruth's platform to generate practice scenarios. When a request is refused, her code catches it and tells the trainer to try again by hand. She is moving to Claude Sonnet 5.6 and wants the retry to happen in code.

`/claude-api migrate`, a subcommand of the `claude-api` Agent Skill bundled with Claude Code, includes fallback setup. It adds code that retries refused requests through one of three mechanisms: server-side fallback (typically `fallbacks: "default"`), the SDK middleware, or a fallback credit.

The step applies to these target models:

- Claude Fable 5.2, Claude Fable 5.1 and Claude Fable 5
- Claude Opus 5.6, Claude Opus 5.5 and Claude Opus 5
- Claude Sonnet 5.6 and Claude Sonnet 5.5

Ruth's target is on the list, so her migration includes it.